**Self-hosted Claude Managed Agents on Kubernetes: where do I raise CPU and memory for dynamic workflows?**

Edit the server values file. Under `server.resources`, set `requests.cpu` for the CPU and `limits.memory` for the memory. CPU goes in as a request, and memory goes in as a limit.

The target is 4 vCPUs and 8 GiB of memory for each server, or 9 GiB if you use the Files API. That sizing applies when workflow runs often approach 128 concurrent workflow agents, the most that a server runs under the default `scheduler.max_concurrent_turns`. Workflow agents are those started by an agent-written script under dynamic workflows, which are in beta. The `server.resources` keys are the Kubernetes route. On Docker Compose, you size the host instead.